**Q: I remember Anthropic's close-management skill putting the soft close on day four and the hard close on day five. Do I have that right?**

Yes. The month-end close checklist in the close-management skill, from the finance plugin of Anthropic's knowledge-work-plugins repository, starts with a pre-close phase in the last 2-3 business days of the month. Five close days follow, labeled T+1 to T+5, where T+1 is the first business day after month-end. The soft close falls on T+4, when all journal entries are finalized. The hard close falls on T+5, when the financial statements are finalized, and the period is locked in the ERP/GL system that same day.